Lucía deployed the bundled GitHub and Microsoft 365 connectors to her fintech team without any permission rules, and now wants to know when Claude will stop and ask before changing something.

In Claude Desktop on third-party (3P) deployments, every built-in server entry in `managedMcpServers` accepts the same per-tool `toolPolicy` as any managed server. With no policy, Claude asks the user before each call to a built-in write tool. Two exceptions apply. A task in Auto mode, where a safety classifier decides on calls (Claude Desktop 19.39161.1 or later), generally shows no prompt. And in Claude Desktop 20.12914.0 or later, most Microsoft 365 write tools don't prompt in a Code session in Auto mode or bypass permissions mode. If Lucía wants a prompt before every call to a particular tool, she sets that tool to `"ask"` in `toolPolicy`.